# Reference card: a measured Claude thinking agent (Claude API, Python SDK)

**Request settings.** Anthropic's inventory agent routes all requests, across all questions, through a single `send()` function. Its arguments:

| Argument | Value | Changes between calls? |
|---|---|---|
| `model` | `"claude-opus-5-6"` | No |
| `max_tokens` | `16000` | No |
| `thinking` | `{"type": "adaptive", "display": "summarized"}` | No |
| `system` | A prompt to reflect after each tool result | No |
| `tools` | `[get_record]`, a lookup by ID | No |
| `messages` | The shared history list | Yes, it grows |

**Per-turn counters.** A turn is the set of requests that answers one question. The `ask()` function handles one turn and reports its usage:

```python
def ask(question: str) -> None:
    messages.append({"role": "user", "content": question})
    output = thinking = 0
    while True:
        response = send()
        output += response.usage.output_tokens
        if details := response.usage.output_tokens_details:
            thinking += details.thinking_tokens
        messages.append({"role": "assistant", "content": response.content})
        if response.stop_reason != "tool_use":
            break
        ...  # run the tools, append the results
    print(f"Turn: {output} output tokens, {thinking} for thinking")
```

Initialize above the loop, accumulate straight after each request, and print once the loop has finished.

**Tuning.** More or less thinking comes from adjusting effort. The printed line is the evidence: compare its two numbers before and after the adjustment.

**Still missing for production.**

- A response to stop reasons other than `tool_use`, with `max_tokens` as one example.
- A cap on how many requests `while True:` may send for one question.

**Alternative.** The tool runner performs this same loop, which spares you from writing it by hand.